In the query "a INC-2023-Q4-011", the two terms don't count equally. With a frequency of 1, the incident ID is rated as highly important, whereas "a", at a frequency of 5, is rated low. Everyday words such as "a" and "the" matter far less for search relevance than a rare identifier does. This weighting by rarity is the key insight of BM25 (Best Match 25), the lexical search algorithm that the Claude Academy course "Claude with Amazon Bedrock" uses in its retrieval-augmented generation (RAG) pipeline.